Claude Design moved into Claude, according to an entry dated December 1, 2026 in Anthropic's claude.com changelog. The entry, titled "Claude Design has moved into Claude," says the product now lives inside Claude as an artifact type. That artifact type is available on every plan. Claude Design had also been offered as a standalone site at claude.ai/design, which the same entry scheduled to close on December 14, 2026.